A litigation support analyst at a law firm is asked to get a timeline out of documents hosted on the firm's document review platform. He wonders whether he has to download everything first.

That depends on what is connected. The `/chronology` skill in Anthropic's litigation-legal plugin, which builds a dated timeline of events from matter documents, names four eDiscovery platforms: Everlaw, Relativity, DISCO and Aurora. If a connector to the platform is available, the skill pulls documents by custodian (the person whose files they are) and by date range. If no connector is available, the user provides an export. For the analyst, the first step is to check whether his platform is connected; when it isn't, he exports the documents and points the skill at them.